Midway through switching accounting software, the owner of a bicycle repair shop has both QuickBooks and Xero connected. She is afraid that a monthly review will count the same revenue twice or read from the wrong system.

The month-end-prep skill in Anthropic's small-business plugin, which reconciles a ledger against payment processor settlements, treats ledgers as peers. Any connected ledger can run the close, whether it is MYOB, NetSuite, QuickBooks, Xero or Zoho Books. When two are connected, the skill gives Claude three instructions. Claude asks which ledger holds the books being closed. It reads the other ledger only for what that one uniquely holds. It never sums a figure across both. If the shop owner answers that Xero holds the books, the close runs on Xero, and QuickBooks supplies only what Xero lacks.